Two typical cases call for Claude API user profiles, the feature that lets Anthropic tell each customer's traffic apart within your organization. One is a support chatbot that your app's users talk to. The other is reselling API access to developers, such as through a gateway. What the cases have in common is that your customers, called end customers, use Claude through your product or platform, so their requests arrive under your organization.